Knowing that a linen shirt sells well is not enough for a boutique owner who has to choose whether to feature the navy medium or the sand large, and who does not want to advertise something nearly gone.

Anthropic's Small Business plugin covers this in its content-strategy skill, which writes a sales brief on what to promote. Beyond per-SKU sales (revenue and units for each stock item), the skill pulls three more things from Shopify. Variant performance shows which size, colour or option is actually moving. Inventory on hand keeps a product that is about to stock out from being pushed. Product images and descriptions flow straight into asset generation downstream, the later step where promotional material gets made. The boutique owner's choice between navy and sand rests on the variant data, checked against the stock count.